Noor wraps every run of her agent in hand-written code that opens a telemetry connection first and deletes scratch folders afterward. She'd prefer that the agent framework call that code at the right moments.

The Claude Agent SDK has three session lifecycle hooks, which are callbacks run on agent events, and all three are TypeScript-only:

- `SessionStart` fires on session initialization, for example to initialize logging and telemetry.
- `SessionEnd` fires on session termination, for example to clean up temporary resources.
- `Setup` fires on session setup or maintenance, for example to run initialization tasks.

In TypeScript, Noor puts her telemetry code in a `SessionStart` callback and her folder cleanup in a `SessionEnd` callback, each registered under its event name in the `hooks` object of `options`. The Python SDK offers none of these three events as callbacks, so a Python agent can't register them in `ClaudeAgentOptions`.